# Questions from an inference reseller about the User Profiles API

A company that resells raw inference has registered its customers as user profiles, the per-customer records of Anthropic's User Profiles API. Its engineers raise these questions.

**Which access type describes us?**
`UserProfileAccessType` has two values. Reselling raw inference is `"passthrough"`, and each profile then identifies the company being resold to. The other value, `"application"`, is for a platform whose product uses the API behind the scenes, where a profile is an individual end-user of that product.

**How do we find the customers registered most recently?**
Call `GET /v1/user_profiles`. It lists the profiles in your organization, and the default order puts the newest first.

**We have an ID and want to confirm what is stored under it.**
Use `GET /v1/user_profiles/{user_profile_id}`, which returns that one profile.

**One detail about a customer has changed. Must we resend everything?**
No. `POST /v1/user_profiles/{user_profile_id}` changes a profile's details and leaves unsent fields as they were, so the changed field is enough.

**A customer has closed its account. What now?**
Account closure is an example of when to call Delete User Profile, which is `DELETE /v1/user_profiles/{user_profile_id}`.

**Our logs show the code `user_profile_billing_not_authorized`. Which type carries it?**
It belongs to the `UserProfileBillingNotAuthorizedErrorDetails` object, where it is the value of the `error_code` field.

The get, update and delete operations all address the same path. The method decides the operation:

```
GET    /v1/user_profiles/{user_profile_id}
POST   /v1/user_profiles/{user_profile_id}
DELETE /v1/user_profiles/{user_profile_id}
```